**Decision guide: what the breakdown-diagnosis skill does when evidence is thin**

Anthropic's Claude for Manufacturing plugin includes a breakdown-diagnosis skill that works from five kinds of evidence: close-out notes, sensor data, maintenance history, photos and the manufacturer's manual. Its reference file sets a rule for each common gap.

**Is there no sensor data at all?** Proceed on the other four and say plainly that sensor evidence was unavailable. The reference describes this as very common, since most assets in most plants are not instrumented, and treats it as the normal run, not a degraded one.

**Does sensor data exist but end early?** Check that the exported window includes the failure. Where it stops short, for example an hour before, say so. Reasoning from adjacent data as though it were the event is forbidden, and the reference rates it the highest-risk error available there.

**Is the asset new, with no maintenance history?** Fall back to the manual and to sibling assets of the same model, and state which was used. Where history does exist (what broke before, what fixed it, what was recently replaced), weight recency and symptom similarity together: a recently fitted part may be the cause, or may have been installed wrong.

**Are most close-out notes uninformative?** These are the remarks technicians write when closing a work order, and many say only "Fixed." "Repaired." or "OK now." State the fraction of relevant history that had usable notes, as in the reference's model wording:

> *"Nine prior work orders on this asset. Four have substantive close-out notes; five say only 'repaired' or similar. The pattern below rests on those four."*

A terse note must not be over-read into a pattern. The plugin's shared file `absent-is-not-zero.md` supplies the principle that an empty note is not evidence of a simple repair.